Deploying the claude-quickstarts Cloudflare Containers demo starts in the `cloudflare-containers` directory. After `npm install`, put the environment's `env_...` ID into `wrangler.toml` as `ANTHROPIC_ENVIRONMENT_ID`, then set two secrets and deploy:

```sh
npx wrangler secret put ANTHROPIC_ENVIRONMENT_KEY
npx wrangler secret put ANTHROPIC_WEBHOOK_SECRET    # any placeholder for now
npx wrangler deploy
```

Register the printed URL in the Console (Manage -> Webhooks) for `session.status_run_started`, in the same workspace as the environment. The Console issues a `whsec_...` secret, which then replaces the placeholder through another `npx wrangler secret put ANTHROPIC_WEBHOOK_SECRET`.